Using Meeting SDK credentials or a Meeting SDK signature where Video SDK credentials and a JWT (JSON Web Token) are required is one common cause of a failed join in the Zoom Video SDK UI Toolkit. Three others are an absent or invalid `videoSDKJWT`, a token that has already expired, and a mismatch in the session name or passcode. All four are given on "Common Issues", the UI Toolkit troubleshooting page in the partner-built Zoom plugin for Claude.